**Console agent builder: what does it let me set?**

The visual builder for Claude Managed Agents, which is in beta, splits an agent definition into four groups of fields:

- **Model and system prompt:** choose a model and write the system prompt in a full-width editor.
- **MCP servers:** add remote MCP servers by URL and authenticate the agent so that it can act on your behalf.
- **Tools:** extend the agent with a pre-built agent toolset and MCP tools.
- **Skills:** attach Anthropic or custom skills from your organization's library.

The Claude Console walks you through each of these. The model and the system prompt belong to one group, so you handle them together.